Should a message from Anthropic go to the person who responds to Safety Cases, or to the person who talks with the Anthropic account team? A router built on the beta Safety Cases API (Compliance API) can decide from the Safety Notice's `kind.type`. Contacting the account team is how you answer a notice of kind `question`, and responding to the Safety Case is how you answer `response_requested`. The kind `warning` marks a warning, and the router should also accept kinds that Anthropic adds later.